`kubernetes/server/chart` and `kubernetes/chart` are the two Helm charts that a Kubernetes upgrade of self-hosted Claude Managed Agents touches, in that order. The first is the server chart: its new release migrates the database and starts the server. The second is the sandbox chart, which starts the dispatcher, the component that manages sandboxes, again. Upgrade the sandbox chart only after the server chart's `helm upgrade` has succeeded. If you reach your server through `kubectl port-forward`, restart that command when both are done.